**Q: Our posts need a sign-off before they go out. I gather that Claude can ask for that sign-off in Ordinal and keep tabs on it. Correct?**

Correct. The Ordinal connector for Claude can request approvals and track them, and it can also leave comments for your team. Ordinal is a LinkedIn-first social media platform for B2B teams, and the connector lets Claude work inside your Ordinal workspace. You could have Claude draft a post, request approval for it and add a comment for a teammate in the same conversation. The tools named for this work are `ordinal_list_approvals`, `ordinal_manage_approvals` and `ordinal_manage_comments`.